`[CITE: specific cite needed]` is one of three inline markers used in skill outputs and drafts by the litigation-legal plugin from Anthropic's claude-for-legal repository. It is a placeholder for a legal authority. Counsel fills in or confirms the citation before sending the document. Like the plugin's other markers, it is an action item, and a draft that still carries an unresolved one is not final.